**Q: I'm about to write the usual cursor loop to page through every workspace a federation rule is enabled in. Anything special about paging here?**

Skip the loop. The Claude API's List Federation Rule Workspaces endpoint, `GET /v1/organizations/federation_rules/{federation_rule_id}/workspaces`, returns all of a rule's workspace enablements in a single response. It accepts the `limit` and `page` query parameters, but neither has any effect, and the `next_page` field in the response is always `null`. One request gives you the whole `data` array. Make that request with an OAuth access token that has the `org:admin` scope, because Admin API keys are not accepted on this endpoint.